**Field notes: what users built on Anything**

Anything offers an AI agent, built on Claude and the Claude Agent SDK (tools for building agents on top of Claude Code), that handles whole product builds end to end. Its work covers databases, backend logic, payments, mobile deployment and App Store submission. Anthropic's case study on Anything put output at more than 800,000 apps over the five months before it was written, many from people who had never written code. It described four projects.

**PipelinePro.** Shane, a non-technical founder, built this recruiting ATS (applicant tracking system) and client-intelligence platform. It has Zoho Recruit sync, candidate scoring, AI interview bots and a client portal. At the time of the case study, Shane was already demoing it and selling it to customers.

**Telefan.** French film director Laurent launched this streaming app to help people discover thousands of hard-to-find French TV films. It offers voice-driven discovery.

**The Collective.** This social app is for making friends and meeting people in the Philadelphia area. Its builder had no engineering background.

**An AI radio station.** One user was creating a station where listeners generate music through the ElevenLabs API and earn royalties when their tracks get played. A discovery marketplace was in development.

With Claude, Anything's range grew from simple single-page tools to full-stack, multi-platform applications with backends, mobile apps, API and AI integrations, and product paywalls. Co-founder Marcus Lowe said that this step takes a baseline level of quality: "Claude helped us reach that level of quality, which allowed us to support much more complex applications and deliver a better overall user experience." Lowe also said reliability at scale freed the team to work on the agent and the full user job.